**Q: Someone told me Gambit Robotics is betting that hardware is the next big thing in AI. Is that their view, and what's the logic?**

It is. Anthropic's case study says Gambit Robotics, which makes a Claude-powered kitchen device, sees hardware as the next big wave for AI. The company reasons that as models get cheaper and more capable, the physical devices around them matter more. Co-founder Nicole Maffeo spelled out what that demands of a model: "If you're building hardware that operates in the real world, you need a model that can reason under uncertainty, maintain long-running context, and communicate clearly with humans." She added, "That's where Claude stands out."